**Q: Anthropic scans our Claude Platform traffic for misuse, so why don't those scans show up as `anthropic_access` events?**

An `anthropic_access` event is the Access Transparency record of a person at Anthropic viewing your data. Automated safety monitoring, which checks prompts and responses for misuse, is fully automated. Nobody sees your content at that step, and it generates no `anthropic_access` event.

The monitoring runs in every workspace that uses Anthropic-managed storage or Enterprise Frontier Safeguards (EFS), the option that lets you bring your own storage and do your own review. It does not run on workspaces on Legacy ZDR (Zero Data Retention).